**Agent pinned to `"us"`. Want one unpinned session, agent untouched. How? (Claude Managed Agents)**

Pass a `model` override when you create the session and omit `inference_geo`. The override replaces the agent's `model` object in full, which clears the geography pin for that session alone:

```json
{"id": "claude-opus-5-6"}
```

For a different pin instead of none, include the value:

```json
{"id": "claude-opus-5-6", "inference_geo": "global"}
```

Decide at creation, because the pin can't change mid-session. An override doesn't get around workspace policy either: the pin is validated against `allowed_inference_geos` at session creation and on every turn. Full replacement also drops the agent's `effort`, so restate it in the override if you need it.